Halfway through the setup, a systems administrator has signed the demo's network limit but has no agents yet and no credential for his laptop to claim work with.

The third step of the `openshell-policy` demo in anthropics/claude-quickstarts supplies both. `make apply` runs `ant apply` on `agents/` and `environments/`, creating the demo agent, the reviewer, and a Claude Managed Agents environment for each. It then maps the worker environment to the `hello` profile.

```sh
make apply
cp .env.example .env    # uncomment ANTHROPIC_ENVIRONMENT_KEY= and set it
```

Once `make apply` has run, he mints a key in the Console by opening Environments, then the environment `ant apply` just created, then Keys. That key goes into `.env` as `ANTHROPIC_ENVIRONMENT_KEY`. The README says a file is fine for the demo, and that in production the key belongs in a secrets manager.